`Set-Content -NoNewline -Encoding ascii` is how the Windows PowerShell steps of the MCP tunnels quickstart (Claude Platform, research preview) write files such as `hello_server.py` and `data/tls.ext`. A here-string is piped into it:

```powershell
@"
subjectAltName = DNS:$env:TUNNEL_DOMAIN,DNS:*.$env:TUNNEL_DOMAIN
authorityKeyIdentifier = keyid,issuer
extendedKeyUsage = serverAuth
"@ | Set-Content -NoNewline -Encoding ascii -Path data/tls.ext
```

The Windows steps save the certificate signing request (CSR) as `data/server.csr`. Their macOS/Linux counterparts use `cat` heredocs, save the CSR as `/tmp/server.csr` and finish certificate generation with `chmod 644 data/tls.key`.